**Can you walk me through two consecutive requests, cache-wise, when I add a lasting instruction mid-conversation?**

On the first Claude Messages API request, put `cache_control` on the last block that stays the same across requests: the end of the top-level `system` field, the end of your tool definitions, or a stable point in the history. Append the new `role: "system"` message after that breakpoint. The prefix hash doesn't change, so the prompt cache still hits.

By the second request, the message is part of the stable history. Move the breakpoint past it yourself, or let automatic caching do so, and it is read from cache like any other turn. That second step doesn't apply to turn-scoped messages (beta, `clear_at: "next_user_message"`), which accept no `cache_control` and are skipped by automatic caching.